**A variable defined here is undefined there**

A value set through an application's custom REPL cannot be read by code running in Anthropic's sandbox, and a file written in that sandbox does not appear to the application's Bash tool. Each side keeps its own variables, files and state. On the Claude API, the developer's tools run in an environment that the developer controls, whereas the code execution tool runs in a sandboxed container at Anthropic. Offering both in one request puts Claude in what is called a multicomputer environment.